**Three mistaken assumptions about sending PDFs to Claude from Rust**

Newcomers to the Files API in the Anthropic Rust SDK sometimes arrive with expectations that the working pattern does not match. Here is that pattern, with `client` as the SDK client:

```rust
let upload = Upload::from_path("report.pdf").await?.content_type("application/pdf");
let file = client.files().upload(upload).await?;

let question = MessageParam::user([
    DocumentBlockParam::from_file_id(&file.id).into(),
    ContentBlockParam::text("Summarize this report."),
]);
let params = MessageCreateParams::new("claude-opus-5-6", [question], 16000);
println!("{}", client.messages().create(params).await?.text());
```

**"Uploading the PDF is how I get the summary."** The upload returns a file object, and what the program takes from it is `file.id`. The summary comes from a second request, in which the ID appears inside a document block next to the written instruction.

**"Questions about files go through the files client."** They go through the Messages API. `MessageCreateParams::new("claude-opus-5-6", [question], 16000)` constructs the request, `client.messages().create(params).await?` submits it, and calling `.text()` on the response produces Claude's reply as text. The client returned by `client.files()` handles the files themselves, with `upload`, `download`, `list`, `retrieve_metadata` and `delete`.

**"The Files API has to be switched on with a beta header."** No such header is needed. The listing calls `client.files()` directly and sets nothing extra.